A 3D-printing shop exposes a tool that adds a part to the print queue, and its agent prepares large orders using many helpers. The developer assumed each helper needed its own listener to get tool calls answered. Claude Managed Agents (beta) doesn't require that. The helpers are threads of a workflow run, one execution of a program the agent wrote to run other agents, and your client answers their tool calls from the primary stream, which is the session's event stream. The threads can still be listed, read, and streamed like any child thread when someone wants detail.

The tool itself needs care. A run can create more than one thread for the same piece of work, so the same part may be queued twice. Make the tool safe to call twice, for instance by ignoring a request whose order line is already in the queue.